When a company reports after hours, the first two documents needed for a model update are the earnings release and the call transcript. Claude can fetch both inside Claude Cowork, and the route it uses is the S&P Global connector. Enabling that connector is a required setup step for Anthropic's post-earnings model update workflow, so it should be turned on before the user asks Cowork to pull the data.